**Maintenance log: preparing Go, Rust, and shell code for Claude API version `2026-10-21`**

**Monday.** Ticket opened to adopt Claude API version `2026-10-21`. Each major version of an Anthropic client SDK sends a single API version by default, and moving to a newer API version is done by upgrading to a new major version of the SDK. A minor or patch update inside the same major line leaves the default where it is. The ticket was reworded as a set of major-version upgrades.

**Tuesday.** Inventory of what calls Claude:

| Component | Package | Latest version |
| --- | --- | --- |
| Billing summarizer (Go) | `github.com/anthropics/anthropic-sdk-go/v2` | `2.27.0` |
| Log classifier (Rust) | `anthropic` on crates.io | `0.5.0` |
| Nightly scripts | `ant` CLI, from the releases of `github.com/anthropics/anthropic-cli` | `2.24.0` |

**Wednesday.** To stop copying numbers by hand, we now fetch Anthropic's machine-readable list of the latest CLI and client SDK versions:

```bash
curl https://platform.claude.com/docs/sdk-versions.json
```

**Thursday.** Notes for reviewers on what to retest after upgrades. The Go SDK is configured with functional options and cancels work through a context, so the summarizer's cancellation tests need a rerun. The Rust SDK is an async client with typed requests and typed errors, and it is in beta; the classifier's error matching gets a close read. The shell scripts depend on the typed flags and response transforms of the `ant` command-line tool, so we will compare their output before and after any CLI update.

**Friday.** Open item: confirm, for each SDK separately, which major version sends `2026-10-21` by default before changing a dependency.